**Questions and answers on the Informatica Data Exploration plugin**

*Where is it listed, and what kind of plugin is it?*
Informatica Data Exploration appears among the plugins in the Claude marketplace on claude.com, where its page carries an "Add to Claude" link. It is a domain-agent MCP server, MCP being the Model Context Protocol. Its two stated purposes are data exploration and MDM (master data management) entity discovery in Informatica's IDMC.

*Which agent does the work behind it?*
The server wraps CLAIRE's data-exploration agent, an Informatica agent also described as the Claire discovery agent. Through the wrapper, that agent's skills for exploring dataset content and mastered entities become available to AI agents.

*How many tools does it provide?*
There are four. Their names are `data_explore`, `get_skill_execution_updates`, `master_data_explore` and `request_upload_url`.

*How does it relate to the planner MCP?*
The planner MCP is one layer above it. According to the marketplace listing, this arrangement serves callers who already know that exploring data is what they want. Such callers can invoke discovery directly through the Informatica Data Exploration server instead of running a whole plan.

*Who would use it?*
The intended caller is one whose task is already defined as exploration in IDMC, whether of a dataset's content or of mastered entities, and who therefore wants the CLAIRE discovery skills themselves rather than a full plan.